A DevOps team builds an incident-triage agent on Claude Platform on AWS. It investigates over many turns, and each turn should draw on what Claude reasoned before. A teammate proposes Claude Mythos 5.2 after seeing it used this way on the Claude API.

The relevant feature is preserved thinking, which determines whether a model can use thinking blocks sent back from earlier turns. Claude Platform on AWS makes it available through both the Messages API and Managed Agents, for seven models: Claude Fable 5.2, Claude Fable 5.1, Claude Opus 5.6, Claude Opus 5.5, Claude Sonnet 5.6, Claude Sonnet 5.5, and Claude Haiku 5.5. Neither Claude Mythos 5.2 nor Claude Mythos 5.1 is listed for this platform.

The team should choose among those seven. The list is identical for both APIs, so the model choice holds whichever one runs the agent.